**Reading Anthropic's compliance notices through AWS or Google Cloud**

A team that reaches Claude through Claude Platform on AWS, or through Google Cloud (Anthropic managed), has a curl example of its own for fetching the compliance review notices that Anthropic addresses to organizations, such as warnings, questions and requests for a response. The operation in both cases is List Review Notices, a beta Claude API endpoint called with `GET /v1/compliance/review/notices`. These two cloud examples sit alongside a third one, which sends the request straight to `https://api.anthropic.com`.